After an hour of looking for a way to send his connector to Anthropic from the Claude Console, the developer of a wedding seating-chart tool asks a colleague what is unusual about their setup. The answer: their Console organization uses a customer-managed encryption key.

That setting explains the dead end. He is setting up sign-up from your connector, where Claude shows a dialog box offering **Continue with Claude** to people who add a connector. Anthropic has to turn that dialog box on for the listing. When the Console organization has a customer-managed encryption key, submitting connectors in the Console isn't possible, so his next step is to contact Anthropic support. Zero data retention and HIPAA readiness are other examples of data settings with this effect.

Signing in with Claude is a Beta Service that might not suit production use, and its behavior can change during the beta.